**Pre-launch checklist: a chat interface for a Claude Fable 5.2 agent**

Run through these items before putting a tool-calling agent in front of people who watch it work. Interactive settings are where frequent updates matter most.

1. **Expect sparse text.** Claude Fable 5.2 sometimes writes little for the user during long runs of tool calls, and it might make its first call without stating its plan. Before changing any prompt, confirm that the client is receiving the updates the model does write.

2. **Know where updates travel.** Between tool calls, Claude Fable 5.2 reports what it found and what comes next in progress-update `thinking` blocks. They are not `text` blocks.

3. **Check the display setting.** `thinking.display` defaults to `"omitted"`, which leaves the text of those blocks empty. Choose one of two other values:
   - `display: "updates"` returns a short summary of each update. It is in beta and needs the `thinking-display-updates-2026-08-18` header.
   - `display: "summarized"` returns the updates together with summarized reasoning.

4. **Fix the renderer.** Changing the setting is only half the job. An interface that draws only `text` blocks can still look silent through a long agentic turn. Render the `thinking` blocks between tool calls whenever they are non-empty.

5. **Review the approval controls.** When the agent pauses for a decision, look at the message your interface sends back. Claude Fable 5.2 should be told exactly what is wanted, so a thumbs-up or a one-word "go" or "continue" is a poor reply. A button can send a full sentence that names the action, for example "Yes, run the migration on the staging database."

6. **Test a long task end to end.** Watch the screen as a user would, and verify that update text shows up between tool calls.